**Can I shorten retention as a test and undo it later?**

*I'm an Owner on our Claude Enterprise org. I'd like to try a shorter retention period, see how it feels, and switch back if people complain. Is there a grace period?*

There isn't, so don't treat this as a reversible test. When you modify the data retention settings of a Claude Enterprise organization, any data that falls outside the new retention period is deleted immediately upon saving. Data past its retention period is permanently deleted and cannot be recovered. If you drop to 30 days, for example, chats and projects whose last activity falls outside that window go as soon as you save, and restoring a longer period afterward won't bring them back.